`model_request_failed_error` has many possible causes, since other failed model requests share the type. For a Claude Managed Agents session with async tools (beta, header `managed-agents-2026-04-01`), one cause to check is the Messages API refusing async tools for the thread's model or for your organization. Begin by interrupting the agent so that its open scripts end. Then create a new session without async tools or, when the model is to blame, with a supported model.